The plugin object in the Claude Enterprise Plugins API reports `display_name`, `description`, `manifest_version`, `content_scan`, `components` and `reach` for the version members are served. To see those same values for any other upload, read that upload's plugin version object, where they apply to that version alone. It also answers who uploaded the files and why: the uploader appears in `created_by`, such as an `api_actor` with an `api_key_id`, and the text supplied at upload time, visible in claude.ai's version history, appears in `release_notes`.